At a freight brokerage, a developer is creating the Keycloak entry that represents the company's self-hosted Claude Managed Agents deployment when it presents workload authorization grants. His instinct is to name it after the deployment's issuer URL for tidiness.

Keycloak calls this entry a client, and its ID must not be the deployment's issuer URL, so he picks another name. The client is configured with **Client authentication** on and **JWT Authorization Grant** as its only flow. He also allows the identity provider that was added earlier for the deployment.

Two tabs cover credentials and keys. On **Credentials**, he selects **Signed JWT**. On **Keys**, he imports the deployment's key set as a **JSON Web Key Set**. The client also needs changes on its **Client scopes** and **Advanced** tabs before it is complete.